A per-message effort change on the Claude API (beta `mid-conversation-output-config-2026-07-01`) is a `role: "system"` message with `content: []` and `output_config: {effort: ...}`. When placed after a turn made up only of `tool_result` blocks, it is deferred until the next user turn that brings new input. The beta covers Claude Fable 5.2 and 5.1, Claude Mythos 5.2 and 5.1, Claude Opus 5, 5.6 and 5.5, Claude Sonnet 5.6 and 5.5, and Claude Haiku 5.5 with thinking on.

```
{"role": "system", "content": [], "output_config": {"effort": ...}}
```